Login events from the VPN, the mail system, and the code host already flow into the security information and event management (SIEM) system at a commercial printing company. An engineer is adding Claude activity and has to decide which columns tie it to the existing logs.

The records to join are the `Activity` records of the Compliance API, which come from its Activity Feed and describe who did what and when. Five fields serve as join keys. Four describe the actor: `actor.user_id`, `actor.email_address`, `actor.ip_address`, and `actor.user_agent`. The fifth, `created_at`, gives the time of the event.

With those mapped, the engineer can line up a Claude file upload with a VPN login from the same email address and IP address around the same time. The feed carries resource events, without prompt or response text.